The Zoom plugin's Android versioning reference, written for a partner-built Claude plugin, has a list headed "Contradictions or drift to watch". One entry concerns the changelog of the Zoom Video SDK for Android package. The reference observes that this changelog points to external support portal pages and does not provide detailed notes inside the package.